In an Outcome loop on Claude Managed Agents (beta), the grader's explanation is the only signal that the writer agent receives, so a rubric should fix its shape. The Claude Cookbook's research-brief rubric asks for "Coverage N/7. Citations M/K verified." on line 1, then a bullet of no more than one sentence for every checklist item that failed, then one for every failed citation, written as "[n] domain - REASON. <what's wrong and what to do>". These rules appear under the rubric's OUTPUT FORMAT heading.